Short on time before a demo, Rafael wants an AI coding agent to write the integration that adds Claude to his language-tutoring app. He hopes this lets him skip learning how requests, tools and agent loops work.

Claude Code can indeed be used to build with the Claude API, so it fits the first half of his plan. The second half does not hold. Rafael still has to review the code that the agent writes for him, and to do that he needs to know what good code looks like.

The Claude Academy course Claude Platform 101 has a standalone lesson on building with the API using Claude Code itself, and the rest of the course supplies the knowledge for that review. The lesson "Building with Claude Code" uses the TypeScript SDK, `@anthropic-ai/sdk`, with Node and npm.